**No prebuilt worker on Google Cloud**

A genomics team wants its agent to run analysis scripts on its own servers. They reach Claude through Claude Models on Google Cloud (Anthropic managed), and a teammate has started installing the `ant` CLI on the server to act as the worker.

That step doesn't apply here. With Claude Managed Agents self-hosted sandboxes (beta) on this platform, you write your own worker rather than running a prebuilt one. Your program calls the Environments Work endpoints directly, authenticates with Google Cloud credentials, and is given the environment ID.

The team therefore skips generating an environment key, installing `ant` on the worker host, and starting the `ant` worker. They still need the `ant` CLI or the SDK on their own machines, where they read queue stats and create sessions. Files the agent writes to its working directory appear in the custom worker's working directory.